**Q: How does `/validate-data` smell-test user counts, revenue and conversion rates?**

The `/validate-data` skill in Anthropic's Data Analyst plugin calls these magnitude checks, and it says any key number in an analysis should pass this "smell test." Each metric type gets its own question.

For user counts, the check is whether the number matches known MAU/DAU figures, meaning monthly and daily active users. Revenue should be in the right order of magnitude compared with known ARR, or annual recurring revenue. Conversion rates face two tests: the rate should fall between 0% and 100%, and it should match dashboard figures.